A cookbook publisher is designing a lead agent that passes chapters to helper agents for testing notes and indexing. The developer copies the agent definitions from Anthropic's hosted examples and assumes that they'll carry over unchanged to the publisher's self-hosted Claude Managed Agents server.

Two parts of that design depend on how the server is set up.

The first is the agent definition, which sets the model, the system prompt and the versions. On a self-hosted server, some fields depend on the server's inference provider, so each field she relies on needs checking against that provider.

The second is the handoff of work to other agents, known as multiagent orchestration. The server's settings can limit dynamic workflows or turn them off. If her design uses them, she confirms those settings with whoever runs the server before building further.